**Bringing back a tool that was dropped from a run**

Editing or replacing the message history won't revive a tool that was removed from the Anthropic TypeScript SDK's beta tool runner; the removal holds regardless of later history changes. To make the tool available once more, hand it back to the runner explicitly. That is a fresh call to `BetaToolRunner.addTools()`, which undoes the earlier `BetaToolRunner.removeTools()`. The `inline-tools-2026-09-15` beta must be enabled on the runner.

```ts
if (database.justConnected()) {
  runner.addTools(queryDatabaseTool); // restores the removed tool
}
```